`search_investigators` is a tool of the ClinicalTrials.gov connector for Claude that identifies the principal investigators and research sites conducting trials in a specific therapeutic area. Its results include investigator names, roles, institutional affiliations, facility locations and the associated trial information. The tool is meant for site selection and for investigator verification, which makes it the one to use when the question is about people and places running studies.